Cutting a Claude bill in half for a nightly translation run requires giving up one thing: the reply no longer comes back on the call that sent the prompt. The requests are handed over first, processing happens asynchronously, and the translations are collected after it ends. Work that needs an answer on the spot doesn't fit this pattern. The feature that charges 50% of standard Messages API prices on these terms is the Message Batches API.